During code review at a library-catalog vendor, one line stands out: the import job sets `committed = true` for any access event from Anthropic that arrives with a position number attached.

That number is `transparency_log_leaf_index`. On Claude Platform, an Access Transparency event on the Activity Feed carries it to give the event's zero-based position in the organization's transparency log, the beta append-only signed record read through the Compliance API. A value of `0` refers to the first leaf, or entry.

The field only points to a position and proves nothing by being present. The job has to verify an inclusion proof, which shows that this specific event sits at that position under a signed checkpoint, before it treats the event as committed. For a newly served event, the proof request returns `404` until a checkpoint covering the position is published, and the job retries after a short delay.